Claude in Academy, the Team and Enterprise setting that lets users work with Claude inside Claude Academy, turns on by default starting December 10, 2026 for organizations that haven't chosen a setting. This happens even where it shows as off before that date. An on or off choice that an Owner or Primary Owner has already made stays in place. Organizations using customer-managed encryption keys (CMEK) and K-12 organizations with FERPA protections stay off until an Owner or Primary Owner turns it on. The setting isn't available with a HIPAA-ready configuration or when Claude runs through the organization's own cloud provider.